A valid signature alone does not earn a workload access to the Claude API through federation. Anthropic verifies the identity provider's JWT using the issuer's public key set (its JWKS), and the JWT must also satisfy the match conditions of the federation rule named in the exchange. When both hold, the workload gets to act as the rule's target service account for a limited time. Workload Identity Federation delivers that access as a token of the form `sk-ant-oat01-...`.